**Q: Can a Claude Code failure hook be limited to certain tools? What does it match on?**

It can. `PostToolUseFailure`, the Claude Code hook event that runs when a tool fails after it starts executing, matches on the tool name. A matcher is the filter that decides whether your handler runs when an event fires, and for this event it takes the same values as the matcher for `PreToolUse`, the event that runs before a tool call.

If you already have a `PreToolUse` hook scoped to the `Bash` tool, the same matcher value scopes a `PostToolUseFailure` hook to failed `Bash` calls. The hook's input also includes `tool_name`, so your handler can see which tool failed.